Knowing that an application calls Claude "on Google Cloud" is not enough to tell whose retention policy applies. With the Anthropic managed variant, Anthropic processes the data under the same policy as the first-party Claude API. With the other, the cloud provider is the data processor, and its platform's data retention and compliance policies set out the equivalent controls. That second variant is Claude Models on Google Cloud (Google managed).